**Is a Claude Tag Bundle's list of repository changes cut short?**

Long lists of repository changes can be cut in the Activity Feed, and checking one flag isn't enough. Repositories that became or stopped being read-only on a Claude Tag Bundle are given by GitHub ID in `read_only_repo_ids_added` and `read_only_repo_ids_removed`, and a cut there sets `read_only_repo_ids_truncated` to `true`. A cut in the write access changes sets `repos_truncated` instead. All of these fields belong to items of `github_access_changes`. Claude Tag's API is a beta, available to Claude Enterprise organizations only.